# Briefing: The Managed Agents MCP Server Left the Cookbooks Repository

Claude Managed Agents is Anthropic's hosted runtime for stateful, tool-using agents. An agent and a sandboxed environment are defined once and then run in sessions that persist files, tool state and conversation across turns. One example built around this runtime, the Managed Agents MCP server, used to live in the anthropics/claude-cookbooks repository under `managed_agents/cma-mcp`.

**Where it is now.** The example moved to the Claude Quickstarts repository. Its current home is:

```
claude-quickstarts/managed-agents/mcp-server-typescript
```

**Why it moved.** Anthropic's explanation rests on a division between the two repositories. The MCP server is a runnable app rather than a notebook, and runnable apps belong in anthropics/claude-quickstarts. The claude-cookbooks repository keeps the notebook demos.

**What stayed the same.** The server's nine tools work the same way as they did before the move. So do both of its transports, meaning the two ways it can be run: as a stdio server and as an HTTP server. Five details of the setup did change. They concern the directory name, the bearer token variable, the default bind address of the HTTP server, a new variable for limiting which agents are reachable, and the way the environment is created.

**Where the old code can still be read.** The last version of the code that lived in claude-cookbooks is at commit `6b671ef`, under `managed_agents/cma-mcp`.